The scheme of a route, `http://` or `https://`, determines whether the last hop of a Claude Enterprise MCP tunnel is encrypted. Your proxy decrypts every request before forwarding it, so with `http://` the request goes on to the Model Context Protocol (MCP) server unencrypted. Choose `https://` if your network needs encryption past the proxy. Such routes need a certificate authority (CA) setting in the proxy settings.